Gregory administers an AWS GovCloud (US) account for a contractor and is setting up Claude Desktop on 3P with Amazon Bedrock. His plan was to sign in to the GovCloud account and turn on the Claude models there, as a single step.

For an AWS GovCloud (US) account, enabling the models takes two steps in a fixed order. Gregory first enables the Claude models in the linked commercial AWS account, and then enables them in the GovCloud account. AWS describes the procedure in [Access Amazon Bedrock foundation models in AWS GovCloud (US)](https://docs.aws.amazon.com/bedrock/latest/userguide/model-access.html#model-access-govcloud). He should also confirm beforehand that AWS offers the intended models in the region he will set as `inferenceBedrockRegion`.